The Code of Conduct for anthropics/claude-code-action, Anthropic's GitHub repository for Claude Code Action, opens with a pledge from members, contributors and leaders. They commit to making participation harassment-free for everyone, regardless of age, body size, visible or invisible disability, ethnicity, sex characteristics, gender identity and expression, level of experience, education, socio-economic status, nationality, personal appearance, race, religion, or sexual identity and orientation. A second commitment is to act and interact in ways that contribute to an open, welcoming, diverse, inclusive and healthy community.